**In Ruby, is the text block class for a Claude reply `Anthropic::Model::TextBlock`? That's where I found the model constant.**

The namespace differs by one letter. In the Anthropic Ruby SDK, the model constant is `Anthropic::Model::CLAUDE_OPUS_5_6` (singular), while the text block class is `Anthropic::Models::TextBlock` (plural). A Messages API reply arrives as content blocks in `message.content`, so you print Claude's words by iterating and filtering on that class:

```ruby
message.content.each do |block|
  puts block.text if block.is_a?(Anthropic::Models::TextBlock)
end
```

The `message` variable is what `client.messages.create` returned. The `is_a?` condition lets text blocks through to `puts` and skips any block of another class.